An engineer has built a warehouse inventory agent that calls a stock lookup, reads the result and asks the model what to do next. To keep the history tidy, his code strips out anything that looks blank before the next Messages API request. On Claude Sonnet 5.6, he notices reply blocks with no text and assumes they are safe to discard.

Those are `thinking` blocks, and a tool-use loop on Claude Sonnet 5.6 should return every one of them to the API unchanged, empty ones included. Having no text is normal: by default, a `thinking` block from Claude Sonnet 5.6 carries a signature and no text.

He removes the cleanup step for these blocks. When the loop adds the assistant's turn to `messages`, each `thinking` block goes back exactly as it arrived, neither rewritten nor filtered out.